**Q: Commented `@claude review stop`, pushed, got reviewed anyway. Repo is on "After every push". What gives?**

That is how Code Review behaves in that mode. `@claude review stop` ends a subscription created with `@claude review always`, but in a GitHub repository set to **After every push**, you keep getting reviews on pushes after you comment it.

To stop push reviews on just one pull request, convert it to a draft, since automatic reviews skip drafts. When you mark the pull request ready for review again, a review starts. While it is a draft, you can still ask for a single review by commenting `@claude review`.